**Five effort values, a list and a fallback**

`low`, `medium`, `high`, `xhigh` and `max` are the effort levels that an operator can declare for a model on a self-hosted Claude Managed Agents server. The operator lists those that the model accepts and picks one member of the list for sessions whose agent names no level. In the model's `models.settings` entry, the list is `effort_levels` and the fallback is `effort_default`. Each becomes mandatory with `effort_supported: true` if the model has no built-in value for it.